**Comparison: the two hardest problems Block gave Claude Fable 5**

In the Anthropic Perspectives interview "How Block orchestrates Claude Fable across thousands of pull requests" (October 8, 2026), Bradley Axen, Block's Head of AI Capabilities, discussed how Claude Opus 5 and Claude Fable 5 changed engineering, how Block orchestrates agents with Fable, and what safeguards do when all employees have frontier models. Asked for the hardest problem Block had thrown at Fable, he named two.

| | Large-scale migrations | Controlling tech debt |
|---|---|---|
| Size | Multiple thousands of pull requests (PRs) | A codebase of about a million lines |
| Difficulty | Humans used to coordinate the work, and models handled one or a few PRs at a time | Block shipped more PRs than ever, so debt built up faster than ever |
| Approach | Fable orchestrated the whole system that did the work | Agents made daily or weekly passes over a whole codebase |
| What the AI attends to | Fable designs data models, API specs and algorithms; worker models edit files and run tests | What needs to be cleaned up and consolidated |

For migrations, a human engineer steered while Fable coordinated many sessions and directed up to dozens of smaller, more cost-effective models like Opus or Sonnet. For maintenance, Axen voiced the agents' question as "How's it going in here? What do we need to clean up and consolidate?"

Axen held that AI's biggest impact at Block was on how it builds things. That started in 2025 with tools like Claude Code, which then required far more manual intervention. With more intelligent models, he said, design and engineering work shifted toward migration design, review of agent behavior and customer-facing features.